A flagged message that was sent with a user profile can't be fetched by a message read on Claude Platform on AWS or Claude Models on Google Cloud (Anthropic managed). The alternative is its Transcript file, found in the Case bucket if the workspace has such a bucket. A second limit covers every read on these two platforms: the message must be listed by one of your Safety Cases. Both restrictions belong to the Safety Cases API, a beta part of Anthropic's Compliance API.